**Q: `model` takes plain text like `opus`, so I figured the Claude Tag reply mode would take `"automatic"` the same way. No?**

No. `reply_mode` is an object with a `type` field. The Claude Tag API (beta, Claude Enterprise organizations only) answers `400` to a string, to an object with no `type`, and to an object whose `type` it doesn't know. All three are refused whether the target is a Slack channel or a workspace.

Refused:

```json
{"settings": {"reply_mode": "automatic"}}
```

Valid for a channel:

```json
{"settings": {"reply_mode": {"type": "automatic"}}}
```

The known types are `automatic`, `mention_only`, `always_awake` and `thread`. The valid form still gets `400` from a workspace or from a channel that can't store a reply mode.